**I made a test call through our Claude Enterprise MCP tunnel, got coffee, then checked the proxy log. Empty. What did I miss?**

The window: the log commands look back 2 minutes, so run them within 2 minutes of the call. Use that install's own cluster context, name and directory.

Docker Compose:

```bash
docker compose logs --since 2m mcp-proxy | grep "request completed"
```

Helm:

```bash
kubectl -n mcp-tunnel logs -l app.kubernetes.io/component=gateway \
  -c mcp-proxy --prefix --tail=-1 --since=2m | grep "request completed"
```

With several clusters or hosts, the request may also have arrived at a different install, since any connected tunnel client can receive it. Read the log on each one and repeat the call until each shows a new line, unless your procedure names the install to test.